`user.message` is the right kickoff for a Claude Managed Agents (beta) session or scheduled run whose work is changing records in outside systems. Filing, escalating and closing tickets are examples. Such work does not start with an outcome, the goal graded against a rubric and set by `user.define_outcome`. There is one exception. If the same session also produces an artifact, such as a report, a dataset or a PR, the artifact decides, and the session keeps an outcome.